Verifying email addresses from Claude, in the case of one marketplace plugin, involves two included pieces. A connection reaches the host `api.mailprobe.dev`, and a skill covers verifying addresses with the plugin's tools. The connection is labelled Mailprobe and the skill is called `mailprobe`, and both are listed as the contents of the MailProbe plugin in the Claude marketplace.